Claude's tool use requests have to be acted on by something in your application: each request must be spotted, your function must run, and the output must travel back in another API call, again and again until Claude asks for no more tools. You can code that repetition by hand as a manual agentic loop, or you can hand all of it to an SDK helper. That helper is the tool runner, available in beta in the Python, TypeScript, Java, Go, Ruby, PHP and C# SDKs for the Claude API.